Custom roles on Enterprise plans decide whose work can move from standalone Claude Design to Claude. Each project owner's role needs the Artifacts permission. An owner of a design system also needs Design systems in their role, and under the HIPAA-ready configuration every project owner's role needs Design as well. When a role is missing a permission it needs, that person's projects and design systems remain in the standalone version until the role is fixed.